Structured outputs (on models that support the feature), system prompt instructions, and `output_config.format` are the three replacements for assistant message prefill in the Claude API. Prefill means ending the request with a prefilled assistant message. The replacements are needed on Claude 4.6 and later models and on Claude Mythos Preview, which answer a prefilled request with a 400 `invalid_request_error`.